`releases-only` bumps in the `bump-plugin-shas` action (anthropics/claude-plugins-community) are forward-only. If the "latest" GitHub release is not ahead of the current pin, as with a chronological back-patch or a deleted release, the bump is refused. The `freeze-shas` input takes precedence, so a plugin named in both lists stays frozen. The two differ in kind: `freeze-shas` is a hard hold, while a `releases-only` entry still bumps automatically once the developer cuts a release.